**Q: What does Restrict do in Claude Tag's guest setting?**

**Restrict** is the default value of **How should Claude work in channels with guests**. Under it, Claude doesn't reply in a Slack channel that includes a guest. If someone mentions Claude there, it posts a short notice that it doesn't respond in channels that include guests, with a link to the setting.

Slack Connect channels, those shared with another company, follow the same setting with one difference: under **Restrict**, Claude posts no notice in them. To get replies in either kind of channel, the setting has to be changed to **Channel only** or **Full access**.